# Claude Code managed settings as seen through the Compliance API

An organization can serve Claude Code managed settings in one of two modes. In the first, a single organization-wide settings document is served. In the second, settings come from group-based profiles. The Claude Compliance API endpoint `GET /v1/compliance/activities` records a switch between the two modes as `org_claude_code_managed_settings_mode_updated`.

Group-based serving has two parts: the profiles themselves, and the list that connects them to people.

**Profiles.** Each profile has a settings document, and three activity types follow its life:

- `org_claude_code_managed_settings_profile_created` appears when a profile is created for the organization.
- `org_claude_code_managed_settings_profile_updated` appears when a profile is renamed or its settings document is replaced.
- `org_claude_code_managed_settings_profile_deleted` appears when a profile is deleted.

The created and updated records point to profile contents by identifier and version. The settings document is not included, so a reader of the feed learns which version came into being but cannot read its settings there.

**The assignment list.** This list is a ranked mapping from user groups to settings profiles. It can also name a catch-all profile for users who belong to no listed group, and that catch-all is optional. When the list is replaced, the feed shows `org_claude_code_managed_settings_assignments_updated`.

An assignment can also stop working through the deletion of a group. If a group with an assigned profile is deleted, the profile no longer applies through that group, and the feed records `org_claude_code_managed_settings_assignment_deactivated`. The thing deleted in that case is the group. Deletion of the profile is a different event with its own type, `org_claude_code_managed_settings_profile_deleted`.